The Linux Video SDK and Windows Video SDK are C++ SDKs, according to the Zoom plugin's `build-zoom-video-sdk-app` skill in anthropics/knowledge-work-plugins. Both support raw media capture and injection. They are aimed at different products: headless bots on Linux, desktop applications on Windows. The skill links `linux/SKILL.md` and `linux/linux.md` for the first and `windows/SKILL.md` for the second, plus an API reference for each.